Mei's single research agent works, but her company now wants more. Different kinds of work should go to different specialists, the system needs rules on how it operates, and the CEO wants a different kind of report than the engineers do.

The Claude Cookbook notebook to open is `01_The_chief_of_staff_agent.ipynb`. It follows "The one-liner research agent" (September 12, 2025) and moves from single agents to multi-agent orchestration with the Claude Agent SDK, meaning several agents directed by one. Its three topics line up with her requests:

- Orchestrating specialized subagents, the agents that work under a coordinating agent.
- Implementing governance through hooks and custom commands.
- Adapting output styles for different stakeholders, such as executives versus technical teams.

The earlier research notebook is the foundation for it, covering stateless `query()` calls, the stateful `ClaudeSDKClient` and a reusable Python module, so Mei's existing experience prepares her for this step.